**A gateway ARN in a Managed Agents response on Bedrock**

An MCP server can be described by a gateway ARN, as the sample reply to archiving a Claude Managed Agents agent on Amazon Bedrock shows. The value `arn:aws:bedrock-agentcore:us-east-1:111122223333:gateway/example-gateway-a1b2c3d4e5` is stored under `gateway_arn`, next to a `name` of `example-mcp`. That entry is tagged `"type": "aws_agentcore_gateway"`, and the beta Archive Agent endpoint's example places it in the agent's `mcp_servers` list.